**When the engineering queue is months long**

An office manager needs a simple way for staff to request equipment and for supervisors to say yes or no. She filed a ticket with the developers, but product work comes first and her request keeps slipping.

Major, a partner product on the Claude Marketplace whose builder is powered by Claude, says in its listing that users can "chat your way to internal apps like trackers, portals, and approval flows, without waiting on engineering." The method is conversation: the user builds the app by chatting.

Her equipment request process is an approval flow, one of the three examples the listing gives. The other two, trackers and portals, are offered as further instances of the internal apps that can be built this way. The listing files this capability under "Build the tools your team needs."